Promotion to Core Protocol is an optional lifecycle step in SEP-2133, the Final Model Context Protocol extensions proposal created 2025-01-21. Some extensions MAY eventually become core protocol features, and that transition SHOULD be treated as a Standards Track SEP with its own, separate core maintainer review. Promotion does not suit every extension. Those specific to an industry are one example, and such extensions may stay extensions indefinitely.